**`moderate_message` vs `moderate_message_with_definitions` in Anthropic's Claude moderation examples: what changed?**

The second argument changed, and so did the text built from it. Both Python functions ask Claude whether a message warrants moderation. `moderate_message` takes `unsafe_categories`, a plain collection of names. `moderate_message_with_definitions(message, unsafe_category_definitions)` extends it by taking a mapping from each category name to its definition, which it flattens like this:

```python
unsafe_category_str = "\n".join(
    f"{category}: {definition}"
    for category, definition in unsafe_category_definitions.items()
)
```

The newline-joined entries go between `<categories>` tags in the prompt, while the user content under review sits between `<message>` tags:

```
<message>{message}</message>

<categories>
{unsafe_category_str}
</categories>
```

Claude therefore reads every name together with its meaning.